A summer intern reading a draft earnings note sees a column headed Q3'24A beside one headed Q4'24E and wonders which numbers the company reported and which ones the analyst is forecasting. The letter at the end tells her. In the report template of the earnings-analysis skill, which belongs to the earnings-reviewer agent plugin in Anthropic's financial-services GitHub repository, year notation uses A for actual and E for estimate.

Q3'24A therefore labels actual results for the third quarter of 2024, and Q4'24E labels an estimate for the fourth quarter. The E suffix also appears on full years in the template's tables, as in FY2024E and FY2025E. When the intern builds her own table for an earnings update in this format, she adds A to periods with actual results and E to periods that are still estimates.